**Timeline: two sessions in `06_memory.py`**

The sixth program of the Building blocks code-along (`anthropics/cwc-workshops`) pairs the memory tool with context editing. Like the other five, it is one standalone Python file written against the plain Messages API with no framework.

**Saturday night, in the sample story.** Sutro is a made-up robotaxi company in San Francisco. Fourteen of its cars stop in-lane at Fell & Masonic just before a festival lets out. All six programs share this story, but it isn't needed to use the code, and you can swap in your own data.

**Session 1: the Saturday debrief.** The memory tool is client-side and generally available. Claude asks to `view` and `create` files under `/memories`, and the developer's code decides where those files land. In this program they land in `./sutro_memories/`.

**Session 2: a week later.** A brand-new conversation begins and reads what session 1 wrote. The `memory.` lines in the session 2 output are the ones to watch.

**If a conversation gets long.** The request that carries the memory tool also turns on context editing, which drops old tool results server-side. The Building blocks README lists context editing as a beta (`context-management-2025-06-27`).

**After the run.** Look in `./sutro_memories/` to see what was written. The API kept none of it.

**The rerun.** Every Building blocks program follows one routine: run the file, read the output, change the line marked `CHANGE ME` near the top, and run it again. Here the value is `NEXT_WEEK`, and the suggested edit is to ask what it remembers from last Saturday.

```bash
python 06_memory.py
```

The program wipes and recreates `./sutro_memories/` on every run, which is intentional.